`defer_loading: true` and the `tool_addition` block together let a Claude API harness add a tool mid-conversation without failing the preserved-thinking prefix check, the test that the conversation before a replayed `thinking` block is unchanged. The new tool is appended to `tools` with `defer_loading: true`, which is safe while the tool is unreferenced. A `tool_addition` block inside an appended `role: "system"` message then announces it. A regular, non-deferred tool must never be appended to the array. The announcement requires a model that accepts mid-conversation system messages; Claude Sonnet 5, for example, does not.